**Worked example: scripted runs on Claude Code 2.1.275**

A developer runs several non-interactive Claude Code sessions on one machine and upgrades to version 2.1.275. Each run passes a `--system-prompt` whose opening text is fixed and whose closing text varies:

```
You review pull requests for this repository.
__SYSTEM_PROMPT_DYNAMIC_BOUNDARY__
Today's target is the parser module.
```

Because the prompt contains the `__SYSTEM_PROMPT_DYNAMIC_BOUNDARY__` line, the text above that line is now cached globally. The SDK's array form of the system prompt was already cached this way, and 2.1.275 brought the same prompt caching to the flag.

The developer also exports telemetry and has configured an `otelHeadersHelper`. One morning the helper fails. Version 2.1.275 added a startup warning for this case, so that a session silently exporting no telemetry gets noticed.

With editor windows open beside the scripted runs, plan usage is read less often. Editor windows and non-interactive sessions on the same machine now reuse a read made in the last minute, so they do not each call the usage endpoint. A related change for hosted sessions keeps an unanswered permission prompt up after a container restart instead of asking a second time.

Finally, the developer installs a plugin from an npm source. Claude Code fetches it with this command and verifies its integrity:

```
npm pack --ignore-scripts
```

The package's install scripts no longer run under this method, so a plugin that has such scripts is installed without executing them.